**Review case timestamps on the Claude API: Unix seconds?**

No, they are strings. In the response of List Review Cases (`GET /v1/compliance/review/cases`, beta compliance API), both `created_at` and `updated_at` use the date-time format:

```json
"created_at": "2019-12-27T18:11:19.117Z",
"updated_at": "2019-12-27T18:11:19.117Z"
```

Parse them as date-times and not as integers. `created_at` is when Anthropic sent the case, and the time you have to respond starts there. `updated_at` is when the case last changed: it changes when Anthropic sends the case, when the case closes, and when Anthropic sends a notice about it. The time filters, such as `created_at[gte]` and `updated_at[gte]`, take date-time strings too.